# Walkthrough: one long session in the Claude Code VS Code extension

Marco works on Linux with the Claude Code extension for VS Code. He runs **Open in Side Bar** to put Claude in the sidebar. That command has no listed shortcut, and neither do **Open in New Window** (a new conversation in a separate window) or **Open in Terminal** (terminal mode). On Claude Code v2.1.330 or later he could bind a key to `claude-vscode.sidebar.open` with `"args": { "prompt": "Review this file" }` to get a prefilled conversation.

An hour in, tool activity crowds the conversation. With the chat panel visible, he presses `Ctrl+Alt+F` for **Toggle Focus View** and hides it. Windows shares that shortcut, Macs use `Ctrl+Option+F`, and the command needs extension v2.1.221 or later.

To reread an earlier request, he focuses Claude and presses `Ctrl+Alt+Up`, which runs **Go to Previous Prompt**. `Ctrl+Alt+Down` runs **Go to Next Prompt**. The Mac equivalents are `Cmd+Option+Up` and `Cmd+Option+Down`. Both commands work for him because he has Claude Code v2.1.339 or later with the **New Look** setting on.

Later Claude is waiting on a permission prompt. **Focus Last Message** (v2.1.268 or later) moves keyboard focus there, and it can also move focus to the chat panel's newest message.

Finally Marco types `/` in the prompt box to open the command menu, which runs commands and changes the Claude Code setup. Under **Slash commands** (extension v2.1.257 or later) he filters for `/usage` and runs it. `/remote-control` is available the same way. Menu entries that carry a terminal icon open in VS Code's integrated terminal.